A shared dashboard in Claude, by default, pulls its data through the connections of whoever is viewing it. Each colleague who opens a finance dashboard therefore needs the ledger connected as well. A connector is what gives Claude access to a tool such as a ledger. The sharing step itself is no different from sharing a doc in Claude Docs, and slides are shared that way too. Live sharing, a beta option that the organization must allow and the sharer must turn on, changes this default.